**The `unset` command that precedes Compose work**

This command prepares the terminal used for a Docker Compose upgrade of self-hosted Claude Managed Agents:

```bash
unset ANTHROPIC_BASE_URL ANTHROPIC_API_KEY ANTHROPIC_AUTH_TOKEN
```

It removes three environment variables from the shell. Run it before any Compose command of the upgrade. If the variables stay set, Compose hands their values to your server, and the server then uses them when it makes model calls.